**Q: I did the "Think more ambitiously" exercise in AI Fluency for Scientists and Claude gave me three bolder versions of my experiment. So I'm finished, right? Just pick one?**

Not yet, because the exercise has a second step. In lesson 32 of Claude Academy's AI Fluency for Scientists (beta), you read Claude's response and imagine that someone you work with had suggested those ideas. Ask yourself what feedback you would give that colleague, what you would push back on, and what you like. Then give that feedback to Claude in your course chat and see what it says in reply.